**What permission level do the big Claude Enterprise rollout settings need?**

Owner-level access. The five rollout decisions for Claude Enterprise, which are Structure & Identity, Access, Governance, Spend, and Visibility, are organization-wide settings, and they take Owner-level access in the Claude Enterprise organization. The Claude Academy course "Deploying Claude Enterprise with Confidence" teaches these five decisions, and having Owner access helps you work along in your own organization as you go. The access requirement applies to the settings themselves and not to the course: someone assisting with a rollout can finish the course without being an Owner.